**I keep copying the same commit-message and code-style rules into every repo's `.claude/rules/`. Is there a way to write them once?**

Put them in `~/.claude/rules/` in your home directory. Claude Code applies rules there to every project on that machine, and they use the same format as a project's `.claude/rules/`: instructions split into topic files. Personal code style and commit message format are the kind of conventions the directory suits.

Loading depends on frontmatter. A rule without `paths:` loads at session start, while a rule with `paths:` loads on demand for matching files. Rules are guidance that Claude Code doesn't enforce, so use hooks or permissions for behavior that must be enforced.